On the Amazon Bedrock Invoke API, an unpinned Claude Code setup fills its small/fast slot, the model behind background work like session titles, with an ID such as `us.anthropic.claude-sonnet-5-6` in a `us-*` region. Some regions can hold you at an earlier version. Apart from that regional exception, when none of the `ANTHROPIC_DEFAULT_*_MODEL` pinning variables is set, the small/fast default is Sonnet 5.6.